One webview per rendering context is the maximum when a Zoom App overlays interactive web content on an immersive meeting layout. The overlay is the app's own webview, and the app sets its place with `x` and `y`, its size with `width` and `height`, and its stacking order with `zIndex`. In the Zoom Apps SDK, as documented in the Zoom plugin's guide, the method for this is `drawWebView`:

```javascript
await zoomSdk.drawWebView({ x: 400, y: 600, width: 480, height: 100, zIndex: 2 });
```